You get one chance to copy the value that lets your server verify Claude Managed Agents (beta) webhook deliveries. It appears only at endpoint creation, as a 32-byte string prefixed with `whsec_`, so put it in secure storage right then. This signing secret is one of three components of a webhook endpoint. The others are a list of `data.type` values, which limits the events delivered to those you subscribed to, and a URL, for which HTTPS, port 443 and a publicly resolvable hostname are all required.